**The flagged transcripts do show misuse, but none of the Case's categories describe it. What goes in my response?**

Use the category `other`. In Enterprise Frontier Safeguards (EFS) on Amazon Bedrock, you answer a Safety Case, the file that lists transcripts flagged by automated review, with a JSON response. For confirmed misuse, set `determination` to `violation`. Normally you copy the Case's `policy_categories` that you confirmed, up to four. When none fits, `other` fills that role:

```json
{
  "schema_version": 1,
  "case_id": "<id from the Case file>",
  "submitted_at": "2026-12-17T19:12:40Z",
  "determination": "violation",
  "policy_categories": ["other"],
  "verdicts": []
}
```

Save it as `review-responses/CASE_ID.json` within 7 calendar days of the Case's arrival, and add no other fields, or the response is dropped.